**Permission error on call number one to Claude Models on Google Cloud (Anthropic managed). Quick checklist?**

Check two things on the project you're calling.

First, `claude.googleapis.com` must be enabled. Look for it in this output:

```bash
gcloud services list --enabled --project=my-project-id
```

Second, the caller must hold `roles/claude.user` or `roles/claude.admin` on that project. The read-only `roles/claude.viewer` isn't enough. This grants the user role to a service account:

```bash
gcloud projects add-iam-policy-binding my-project-id \
  --member="serviceAccount:my-app@my-project-id.iam.gserviceaccount.com" \
  --role="roles/claude.user"
```

Replace the project ID and service account with your own. If you made either change just now, wait briefly and retry, because a new grant or a newly enabled service can take a moment to apply.